**The Product Management plugin for Claude: specifications, roadmaps and updates**

Product Management is a plugin listed in the Claude marketplace on claude.com. According to its listing, it covers the full product management (PM) workflow, which it breaks into six activities: writing feature specs, managing roadmaps, communicating with stakeholders, synthesizing user research, analyzing competitors, and tracking product metrics. The plugin is used through slash commands, which are short names that begin with a forward slash. The first three activities deal with defining work, ordering it and reporting on it, and each has its own command.

Defining work belongs to `/write-spec`. This command generates a structured PRD, or product requirements document, and it can start from either a problem statement or a feature idea. The resulting document comes with user stories, a prioritization of the requirements, and success metrics.

Ordering work belongs to `/roadmap-update`, which serves both for planning a roadmap and for reprioritizing one. Three formats are supported. The first is Now/Next/Later, the second is quarterly themes, and the third is an OKR-aligned format, where OKR stands for objectives and key results.

Reporting on work belongs to `/stakeholder-update`. Stakeholders are the people with an interest in the product's progress, and the command tailors its update to the audience that will read it. The listing names three such audiences: executives, engineering, and customers.

A product manager who has an idea to specify, a plan to reorder and a group to inform would therefore use `/write-spec`, `/roadmap-update` and `/stakeholder-update` for those three jobs respectively.